**What to send for the actions after a failed click**

Claude requests three browser actions in a single turn: `left_click`, then `type`, then `key`. The click fails because its element reference is stale, and your application does not run the other two. Those two still get individual answers, each echoing the toolset name and flagged as an error. In the browser use tool of the Claude API (`browser_toolset_20260801`), the reply to every call skipped this way is the "Not executed" result:

```json
{
  "type": "tool_result",
  "tool_use_id": "toolu_01FkP8rTz6uYh2mNq4LsXw7v",
  "toolset_name": "browser",
  "is_error": true,
  "content": "Not executed: an earlier action in this turn failed."
}
```